**Team style guide: writing event code for Claude Managed Agents in Ruby**

These conventions cover code that uses the Ruby SDK's beta session events API.

**Rule 1: choose the method by direction.** The `client.beta.sessions.events` namespace has three methods for this work, and each takes the session ID. Use `stream_events` to open the live SSE stream, `list` (with `auto_paging_each`) to read past events, and `send_` to post events to the session. The trailing underscore keeps the method from shadowing `Kernel#send`.

**Rule 2: Symbols coming in, strings going out.** On a received event, compare `event.type` with `:"agent.message"`, `evaluated_permission` with `:ask`, and `stop_reason.type` with `:requires_action`. Reviewers reject a comparison of `event.type` with the string `"agent.message"`. Hashes handed to `send_` are written with plain strings, for example `type: "user.tool_confirmation"` and `result: "deny"`.

**Rule 3: treat both tool-use events alike.** An `agent.tool_use` event and an `agent.mcp_tool_use` event can each be paused for approval. A pause happens when the permission policy is `always_ask`, or when it is `auto` and no determination was reached. One shared branch handles both.

**Rule 4: answer a pause inside the stream loop.**

```ruby
in :"agent.tool_use" | :"agent.mcp_tool_use"
  if event.evaluated_permission == :ask
    client.beta.sessions.events.send_(
      session.id,
      events: [{
        type: "user.tool_confirmation",
        tool_use_id: event.id,
        result: approve(event) ? "allow" : "deny"
      }]
    )
  end
```

This fragment also illustrates Rule 2: the check uses the Symbol `:ask`, while the reply carries the strings `"allow"` or `"deny"`.

**Rule 5: write a real `approve`.** The helper is not supplied by the SDK. The team implements it by prompting a person or by applying a rule. It returns false when nobody is watching the run, and a version that allows every paused call is never acceptable.